**Automatic triage and untagged posts in Claude Tag**

Claude Tag's automatic triage is a standing role, saved with "remember for this channel", that checks requests for duplicates, answers them, or routes them to an owner. It acts when someone tags Claude on a request. Pair the role with a weekly rollup routine, a scheduled recap of the Slack channel, so that posts that never tagged Claude are still swept.